How many requests per minute does the organization get for Claude Opus 5.6? The Claude Rate Limits API, part of the Admin API, answers that with a filtered request that returns only the entry holding the model, and an alias works as well as a model ID. In the Python SDK the call is `client.organization.rate_limits.list(model="claude-opus-5-6")`. The filter exists on `/v1/organizations/rate_limits` alone, so it can't be sent to `/v1/organizations/workspaces/{workspace_id}/rate_limits`. Its name is the `model` query parameter.